`/rooms/locations` is the Zoom Rooms API path for the collection of Zoom Room locations, and it accepts two methods. `GET` lists Zoom Room locations under the operation ID `listZRLocations`, while `POST` adds a location under the operation ID `addAZRLocation`.

```
GET  https://api.zoom.us/v2/rooms/locations
POST https://api.zoom.us/v2/rooms/locations
```

Both appear under the Zoom Rooms Location tag in the Zoom plugin's `rooms.md` reference in anthropics/knowledge-work-plugins.